The written-consent skill in Anthropic's claude-for-legal repository lists seven kinds of action as routine, meaning a direct precedent is likely. They are officer appointment or removal; equity grants (option, RSU, restricted stock) to existing plan participants; bank account authorization or signatory update; approval of a contract below a material threshold; annual authorization resolutions, such as tax matters and benefits plans; intercompany loan or services agreements at arm's length terms; and a change of registered agent or registered office.